# Worked example: a business owner shapes Claude Duet around her week

Maya runs a small events business and uses Claude Duet (research preview), the proactive agent from Anthropic that she messages in an ongoing thread on her phone.

**Monday: a dashboard.** Maya writes, "Build me one page I can check every morning. Is the business healthy, and where should I look?" When the job is done she opens the Make tab, where finished work appears. A research brief, a financial model, or a slide deck would show up in the same tab.

**Tuesday: a figure to verify.** Claude Duet gives her a total for last month's bookings and names the spreadsheet it came from. It does this for numbers and summaries alike, pointing to the email, file, or spreadsheet behind them. Maya opens the spreadsheet and confirms the total before she repeats it to her team.

**Wednesday: adjusting the updates.** Her updates mention several newsletters. Because she can tell Claude Duet what she wants to hear about and how often, she replies, "Leave newsletters out of my updates. I only want to hear about email that needs a reply from me." Later it flags a moved delivery date, and she adds, "Whenever a date changes, tell me, and also tell me what else it affects."

**Thursday: a first channel.** Maya has worked without channels so far, since they aren't needed to get started. Staffing questions keep returning, though, and she wants them apart from her main thread. She starts a staffing channel, a separate space for that topic. Channels share the same memory, so the split only changes where the conversation happens. She could add channels for sales and events, or keep one per client instead.